**Who in a Claude Managed Agents session is allowed to start a workflow run? I'm new to this and there seem to be agents everywhere.**

Just one: the agent on the session's primary thread. With dynamic workflows (beta), that agent writes a workflow, a program that runs many agents and combines what they return, and starts a run of it. The server creates session threads for the run's agents as the workflow needs them.

Agents working in those threads can't start runs of their own, so runs never nest. If a worker agent finds its piece of the job too large, it can't spawn a sub-run. Any additional run has to come from the primary thread's agent, within the default limit of 10 runs open at once per session.